**Getting back after a quick look at other jobs**

Elena, a technical writer, is restructuring a docs site with Claude Code and presses `←` to glance at her other running tasks. Now she wants her conversation back and worries that `Esc` will drop her at the shell.

Pressing `←` backgrounded her foreground session and opened agent view, the research-preview list of background sessions. Claude Code v2.1.218 made that move show `Your conversation moved to the background` above the list. The same release made `Esc` at the root of agent view return to that conversation instead of exiting to the shell, while double `Ctrl+C` remained the way to exit. If the conversation couldn't be reopened, Claude Code exited and printed a `claude --resume` command for it. On v2.1.218 or later, Elena presses `Esc` to resume her work, or `Ctrl+C` twice to quit.